# Interview practice: what do JSON outputs and strict tools have in common?

*The interviewer asks a candidate about structured outputs on Claude Platform.*

**Interviewer:** We have a schema for JSON outputs, meaning Claude's response follows it. We want to reuse it for strict tool use, where a tool sets `strict: true`. Do we learn a second rulebook?

**Candidate:** No. Both accept standard JSON Schema with some limitations, and the limitations are shared. The split to watch is by model: some rules and limits are different on Claude 5.5 and earlier models.

**Interviewer:** So a schema that passed as a JSON output will pass as a strict tool?

**Candidate:** Not always, because of how it gets sent. If it contains keywords outside JSON Schema, the Python and TypeScript helpers for JSON outputs relocate them into `description`. A strict tool keeps them, and so does a raw schema, which leaves their removal to the developer.

**Interviewer:** How does zero data retention apply?

**Candidate:** ZDR eligibility is qualified. Prompts and Claude's outputs are not stored, but the schema is cached for as long as 24 hours after its last use. Nothing else is cached. Strict tool use shares the grammar pipeline, so the same terms cover it. Covered Models carry restrictions.

**Interviewer:** Is the feature in beta on any cloud?

**Candidate:** Every listed platform shows it as stable. That means Microsoft Foundry, both the Anthropic managed and Google managed variants of Claude Models on Google Cloud, Claude Platform on AWS, Amazon Bedrock, Amazon Bedrock (bedrock-runtime) and the Claude API itself.